**Letting a slow MCP job run behind the conversation**

Tomás builds an assistant for a video studio. It calls a rendering server over the Model Context Protocol (MCP), and the server offers its long renders as tasks. He wants editors' renders to proceed in the background instead of occupying the foreground.

MCP task support in SDK sessions arrived in version 0.3.319 of the Claude Agent SDK for TypeScript. Two conditions apply: the environment variable must be set as below, and the session must use streaming input.

```bash
CLAUDE_AUTO_BACKGROUND_TASKS=1
```

With both in place, an MCP task runs in the background with `task_type` `"mcp_task"`. His app can check for that value to recognize these jobs and label them as renders.

Tomás also needs to confirm which provider his sessions use, because this support is not available on Bedrock, Vertex or Foundry.